The model requested and the model that replies can differ once a Claude refusal has been retried. To tell which one produced the answer, read the model named in the response; to see where one model passed the request to another, look for the `fallback` blocks. This holds for server-side fallback and equally for client-side fallback, the beta SDK middleware. With the Python SDK, the serving model is in `response.model`:

```python
print("Served by", response.model)
```

The `response` here is the value returned by `client.beta.messages.create`.